### Which calls do I need for session events in Python?

*Coming from another agent framework. In Claude Managed Agents, where do I push messages in and get events out?*

Everything sits under `client.beta.sessions.events` in the Anthropic Python SDK's beta namespace, and three methods cover the traffic. Use `.send(...)` to post events from your side, such as tool results and confirmations. Use `.list(...)` to fetch events when you poll. Use `.stream(...)` in a `with` block for a live feed.

```python
client.beta.sessions.events.send(
    session_id=session.id,
    events=[{"type": "user.custom_tool_result",
             "custom_tool_use_id": "sevt_abc123",
             "content": [{"type": "text", "text": "All 42 tests passed."}]}],
)

events = client.beta.sessions.events.list(session_id=session.id)

with client.beta.sessions.events.stream(session_id=session.id) as stream:
    for event in stream:
        ...
```

When a `user.message` starts a turn that you want to stream, open the stream before sending that message.